Users of Haruto's fitness app fill in a form, and his backend slots their answers into a prompt template that asks Claude for a meal plan. The answers currently land in the middle of his instructions, so a goal typed by a user looks much like a sentence he wrote himself.

Haruto can gather the interpolated inputs, meaning the values inserted into the template, inside one descriptive XML tag:

```
<athlete_information>
- Height: {prompt_inputs["height"]}
- Weight: {prompt_inputs["weight"]}
- Goal: {prompt_inputs["goal"]}
- Dietary restrictions: {prompt_inputs["restrictions"]}
</athlete_information>
```

Each placeholder reads from `prompt_inputs`, which holds the form answers. The opening `<athlete_information>` and closing `</athlete_information>` make it explicit to Claude that these values are external input about the athlete, not part of the instructions. His own directions stay outside the tags.